# Ask an engineer: can we pool our customers' Claude Haiku 5.5 chats in one database?

*We run a support platform on the Messages API. Several customers use it, each through a separate account, and all transcripts land in one store. Any worker can resume any chat. We also refresh the system prompt nightly and trim the history when we fail over to another model. What should change for Claude Haiku 5.5?*

Start with the workers. Claude Haiku 5.5 returns thinking blocks, the content blocks that carry its reasoning, and each one is usable only by the account that generated it or an account linked to that one. A worker that resumes a chat under some other account gets a successful response, yet the API has discarded those blocks before the model read the request. One store for several customers is exactly the case to watch. Record which account produced each conversation and send every replay through it.

Next, the nightly refresh. Rewriting `system` in a conversation that is already under way changes content that precedes its thinking blocks, and those blocks are valid only while `system`, `tools` and all earlier messages are untouched. Add new turns at the end and leave the rest alone. When such an edit slips through, the block fails the prefix check, the API's test of that preceding content. A 400 error might follow or might not, so write handling for both.

Finally, stop trimming at failover. When a router or fallback passes a conversation to a different Claude model, it should continue to send the whole history.